Nothing has to be switched on for a Claude agent session to benefit from reused prompt prefixes, at least on one Claude Platform API. There, caching runs at all times, entries last 5 minutes unless configured away from that default, and the session's usage reports what was read from and written to the cache. The API with this always-on behavior is Managed Agents, where prompt caching is in Beta.